Accompanying text is optional when tools are offered or withdrawn partway through a Claude Messages API conversation. A developer may send only the tool blocks or put `text` blocks beside them. Each tool block has to say which tool it concerns, and unless the message defines the tool itself, it does so by reference: its `tool` field is a `tool_reference`, an `mcp_tool_reference` or an `mcp_toolset_reference`. The blocks are `tool_addition` and `tool_removal`, placed in the `content` array of an appended `role: "system"` message under mid-conversation tool changes, which is in beta and requires a beta header.